**Q: Someone reports a "hung" pipeline. What is Claude supposed to establish first under claude-tag-oncall, and how does it classify the time?**

The time chart in Anthropic's claude-tag-oncall plugin starts its verdict from the null hypothesis: before any chart, Claude says whether anything is actually stuck, and as of when. Then every interval in the window goes into exactly one of eight buckets:

- working
- waiting on its own child tasks
- start-up, meaning submission until the first visible work (always stated)
- deliberate waits, such as sleeps and backoff
- waiting on infra
- blocked on a person, such as an approval gate or requested input (stated even at zero)
- stuck or retrying without progress
- unaccounted